Mei builds features for an online grocery service and spends much of her day watching a single AI coding session finish. A bug fix, a refactor and a new endpoint wait in line. When she once opened two sessions in the same folder, their edits got tangled.

The Claude Code team at Anthropic considers parallel work the biggest productivity unlock: run 3–5 Claude sessions at once, each in its own git worktree. A worktree is a separate working directory for the same repository, so each session edits its own copy of the files.

Claude Code has native worktree support built in. Mei can open three terminals and start an isolated session in each:

```
claude --worktree bugfix
claude --worktree refactor
claude --worktree new_endpoint
```

Her three tasks then move forward side by side.